Chronograph, a portfolio monitoring platform for private equity investors, faced resource constraints before it adopted Claude Enterprise. Anthropic's case study lists limited engineering capacity, competing product priorities, and business data spread across HubSpot, Notion, Linear and internal databases, where teams couldn't efficiently reach insights across the silos. Customer success staff searched several systems by hand before client calls. Sales representatives put dozens of hours a week into lead generation, and product and engineering teams depended on lengthy specification documents that slowed development cycles.